A graduate student in an enzymology lab has an export from a 96-well assay with columns for well, sample type, optical density, fluorescence and plate ID. She wants it in a standard format and is unsure what each column should be called once it is converted.

The field classification guide in the instrument-data-to-allotrope skill, part of the Bio-Research plugin in anthropics/knowledge-work-plugins, gives the plate reader mapping to the Allotrope Simple Model (ASM):

| Instrument Field | ASM Field |
|---|---|
| Well | `location_identifier` |
| Sample Type | `sample_role_type` |
| Absorbance/OD | `absorbance` |
| Fluorescence | `fluorescence` |
| Plate ID | `container_identifier` |

Her OD column therefore becomes `absorbance`, each well position becomes a `location_identifier`, and the plate itself is recorded as `container_identifier`. The guide notes that its mappings are derived from the Benchling allotropy library and that the parser source code for the specific instrument is the authoritative reference.